**Q: My self-hosted runner clones our github.com repo without trouble, so its credentials are clearly fine. Why can't Claude add that repo in a Claude Tag channel session?**

The runner's git credentials aren't what grants that access. In a Claude Code self-hosted environment (public beta on Team and Enterprise plans), the Claude Tag channel itself must have access to the github.com repository, even when the runner can clone it.

Channel access comes from settings on GitHub and in your Claude organization. The Claude GitHub App must be installed with that repository included, the GitHub organization must be linked to your Claude organization, and the repository must be granted to the channel. After those are done, start a new thread in the channel and name the repository in your first message.